Kenji's company makes one AI product and licenses several others for internal use. As product counsel, he is unsure which set of duties in a new law he should be reading.

Step 1 of the reg-gap-analysis skill deals with this. The skill is part of the ai-governance-legal plugin in Anthropic's claude-for-legal repository. Before comparing requirements with current practice, it has Claude scope the regulation with three questions: does it apply, when does it take effect, and what is actually new.

On the first question, the skill says "Builder/deployer matters a lot here." Many AI regimes impose different obligations on the entity that develops or provides an AI system than on the entity that deploys or uses it. Claude is told to research which role the company occupies under each regime's definitions and not to assume, so Kenji's answer is worked out regime by regime.